A developer who wants to see the sequence of event types in a streamed Claude API response can loop over the raw events and print each type. The low-level route to that raw iterator in the Anthropic Python SDK is the `stream=True` argument on `messages.create()`. Code that takes this route should not expect an assembled reply afterward, because final-message accumulation is not done for it.

```python
events = client.messages.create(
    model="claude-opus-5-6",
    max_tokens=64000,
    messages=[{"role": "user", "content": "List three chess openings"}],
    stream=True,
)
for event in events:
    print(event.type)
```